A developer runs a recipe-planning website and has noticed that many visitors already use Claude every day. She would like those visitors to enter the site with the account they have, but she doesn't want her server to handle anyone's Claude login secrets.

Sign in with Claude, a beta feature of Claude Platform, fits this goal. It lets Claude users sign up for or sign in to her application with their Claude account. They can start from her app or website, or from her connector in Claude if she offers one.

What her application receives is limited to approved details, such as the name and email address that the user agrees to share. The user's Claude credentials never reach it, because the person signs in to Claude itself.